**The `read:compliance_review_cases` scope (Claude API)**

`read:compliance_review_cases` is a scope that an Admin API key can carry. An Admin API key with this scope can call the beta Get Review Case endpoint of the Claude API, `GET /v1/compliance/review/cases/{case_id}`. That endpoint reads one compliance review case, which is a record of an organization's messages that Anthropic flagged and sent to the organization to review. If the case is one that the key can't reach, the response is a 404.